Lucía maintains an internal wiki that describes every add-on her company's developers use with their AI assistant. A colleague has asked for one that reaches a card network's developer documentation, and she needs an exact inventory of what it exposes before she writes the entry.

The add-on is the Mastercard Developers plugin for Claude, and its marketplace listing shows nine tools:

- `get-services-list`
- `get-documentation`
- `get-documentation-section-content`
- `get-documentation-page`
- `get-api-operation-list`
- `get-api-operation-details`
- `get-oauth10a-integration-guide`
- `get-oauth20-integration-guide`
- `get-openfinance-integration-guide`

Going by their names, Lucía can sort them into four groups: one for services, three for documentation, two for API operations and three for integration guides. All nine names begin with `get-`. The last three correspond to the authentication guides that the listing mentions, for OAuth 1.0a, OAuth 2.0 and Open Finance.